**How long an MCP host keeps a skill's entry**

For as long as a skill's `SKILL.md` sits in the model's context, the host must still hold the entry it loaded that skill from, the record with the skill's `uri`, `frontmatter` and `resources`. The period starts at the load and cannot end before the file has left context. Extending it is permitted, while cutting it short is not. SEP-2640, the Model Context Protocol Skills Extension proposal (created 2026-04-23, Final), says that during this period the host is "acting on" the skill.